**Q: Our Claude Managed Agents job runs overnight from a PHP worker, with nobody around. Can I just auto-approve whenever a tool call pauses so it keeps moving?**

Don't. When nobody is watching the run, answer paused tool calls with `deny`. An application should never answer `allow` to every paused call.

Pauses come from the agent's permission policy: under `auto`, a tool call can stop and wait for your approval, and `always_ask` pauses calls as well. In the PHP SDK's beta sessions API, your worker sees a paused call on the event stream as an `agent.tool_use` or `agent.mcp_tool_use` event with `evaluatedPermission` equal to `ask`. The event loop replies through `$client->beta->sessions->events->send()`. For your overnight worker, that branch of the loop should send `deny` in place of the blanket approval you had in mind.